**I assumed I could export what people wrote in artifact comments by reading the compliance activity feed. I see the events, but where's the text?**

The text isn't in those records. The `claude_artifact_commented` activity (`ClaudeArtifactCommented` object) from the Compliance API's `GET /v1/compliance/activities` records that comment activity took place on a published artifact, for example that a comment was added, a thread's resolved state changed, or a thread was deleted. The `actor` is the user who performed the action, `claude_artifact_id` identifies the artifact, and `comment_action` says what was done. The wording of the comment is stored with the artifact itself and is not part of the activity record.